**Q: I've always managed my usage by dropping from Opus to Sonnet. Is picking a model the only way to control what a task costs?**

You have a second lever in Claude Chat and Cowork, the effort setting, which controls how thoroughly Claude works before it answers. The two levers behave differently.

Switching models changes capability and cost together. Going from a model like Opus to Sonnet is cheaper per token (the unit of text Claude processes), but the model is less capable.

Changing effort alters the cost while keeping the model's core capabilities intact, namely its judgment, reasoning ability and pattern recognition. If you want to spend less without giving those up, stay on the same model and lower the effort.